Printing each active tag key's name beside its ID is a quick first task when working with Claude Enterprise project tags (beta). Put an Admin API key in `ANTHROPIC_API_KEY`, then run this Python SDK code:

```python
client = anthropic.Anthropic()

for tag_key in client.beta.organization.apps.project_tag_keys.list():
    print(f"{tag_key.key}: {tag_key.id}")
```

The most recently created category prints first, since `client.beta.organization.apps.project_tag_keys.list()` orders active keys from newest to oldest.